**Self-test: getting image bytes into a Claude request**

Try each question before reading its answer. All of them concern image blocks (`"type": "image"`) in a `user` message of the Claude Messages API.

**1. A folder holds JPEG, PNG, GIF, and WebP files. Which media types describe them, and are all of them supported?**

All four are supported. The values are `image/jpeg`, `image/png`, `image/gif`, and `image/webp`.

**2. In Python, `httpx2.get(image_url).content` returns an image's bytes. What remains before they can go in the block?**

The bytes must be base64-encoded and turned into a string. That string becomes `data`, next to the matching `media_type`:

```python
import base64
import httpx2

image_url = "https://platform.claude.com/docs/images/vision-example.jpg"
image_data = base64.standard_b64encode(httpx2.get(image_url).content).decode("utf-8")

image_block = {
    "type": "image",
    "source": {"type": "base64", "media_type": "image/jpeg", "data": image_data},
}
```

**3. A colleague using the `ant` CLI plans to encode `vision-example.jpg` by hand and paste the result into YAML. Is that necessary?**

No. In the YAML given to `ant messages create <<'YAML'`, a path with the `@` prefix is enough, because the CLI then encodes the binary file as base64 on its own:

```yaml
source:
  type: base64
  media_type: image/jpeg
  data: "@./vision-example.jpg"
```

**4. Does the question about the picture need a separate message?**

It doesn't. Claude reads text and images in the same request, so a block such as `{"type": "text", "text": "What is in the above image?"}` can share the `content` array with the image block.